**Getting Claude 3.7 Sonnet to consult the internet in March 2025**

To have answers informed by online information at the March 20, 2025 launch, users needed a setting switched on and the right model selected. The model was Claude 3.7 Sonnet, and the setting was a toggle in profile settings. With both in place, Anthropic said, "When applicable, Claude will search the web to inform its response." The toggle enabled the feature Anthropic calls web search.